**Two causes, one rejection of `block_binding`**

With thinking turned off, or with the beta header `thinking-binding-controls-2026-08-01` lost on its way to the Claude API, a request carrying `thinking.block_binding` can be refused. Check both: whether a proxy or library dropped `anthropic-beta`, and whether thinking is `"disabled"` or `"between_tools"`. The `"drop_block"` setting for preserved thinking, on models such as `claude-sonnet-5-6`, needs `type` set to `"adaptive"`. The error that points to either cause ends with `block_binding: Extra inputs are not permitted`.